Only the account owner (multi-account) can authorize a Zoom scope that carries the `:master` suffix, and someone with an admin role is needed for `:admin`. Scopes without any suffix are user-level and open to authorization by any user. The suffix marks the scope level. The zoom-oauth skill in the partner-built Zoom plugin for Claude, from the GitHub repository anthropics/knowledge-work-plugins, lays out these levels and links to `concepts/scopes-architecture.md` for detail.